"Ghost frame" or "stale composition" artifacts can appear in a Zoom Meeting SDK for Windows app when the parent window is moved. With Direct3D, the swap chain's presentation is tied to the window's screen position through Desktop Window Manager (DWM) composition. The child window follows its parent without help, yet the swap chain's DWM surface coordinates may lag behind. Forcing the SDK to re-present at the new coordinates is the job of the share render's `HandleWindowsMoveMsg()`.